**Decision guide: choosing a level of review for Claude Code work**

**Did you watch the run?** If it was a short Claude Code session and you saw the messages go by, a quick glance at the result is enough. If the run was unattended, or it was a continuous integration job with no person in the loop, plan a real check. You have to rebuild the picture of what happened afterward, because nobody saw it live.

**Was the run in auto mode?** This answer doesn't change the level of review. Auto mode's classifier looks at most actions for danger and flags the dangerous ones, but it makes no judgment about whether the code is correct. Pick your bar from the amount of supervision the run had, and don't lower it because the classifier was on.

**Does the change matter?** If so, get a cold second opinion. Start a fresh session or a sub-agent and have it review the changed code without any memory of how the code came to be. Teams that already run a sub-agent code review before a pull request can aim that same review at the unsupervised run.

**Why not ask the original session to review itself?** The run that wrote the code is invested in its approach and may have talked itself past a problem along the way. A fresh session or sub-agent has no stake in that approach, so it catches what the author rationalized away.